**Seeing which Compliance API keys exist, without their secrets**

Anthropic's Compliance API describes every Compliance API key configured for an organization hierarchy while never returning a key's secret value. A key's record gives its unique identifier (`id`), its `name`, its creation details (`created_at` and `created_by_id`), an `is_active` flag, a `scopes` array of strings, an `expires_at` timestamp, and a `type` of `"compliance_api_key"`. These records come back from the Get effective organization settings endpoint, oldest key first, in the array called `api_keys`.